**`PostToolUse` in Claude Code misses failed calls. Bug?**

I expected it to fire after every tool call.

**Answer:** That is intended: `PostToolUse` fires only after a tool call succeeds. Failures have their own event. Here are the Claude Code hook events around tool calls:

| Event | Timing |
| :- | :- |
| `PreToolUse` | Before the call executes, with the ability to block it |
| `PostToolUse` | After the call succeeds |
| `PostToolUseFailure` | After the call fails |
| `PostToolBatch` | After a whole batch of parallel calls resolves, ahead of the next model call |

To cover both outcomes, register your hook under `PostToolUse` and `PostToolUseFailure`. If you care about the point when a group of parallel calls has finished, pick `PostToolBatch`.